A tutoring company's engineer, Tomasz, has been pasting notes about each student's progress into the opening message of every agent session on Amazon Bedrock. He wants those notes kept in their own named place that a session can be connected to.

A memory store in the Managed Agents beta of the Claude API on Amazon Bedrock matches this. The `memory_store` object is a named container for agent memories. Tomasz creates one with `POST /anthropic/v1/memory_stores` and saves the `id` from the response, a value such as `memstore_01Wf3kQ8tZxB2mVr7HcJ4aNd`. To connect the store to a session, he lists it in that session's `resources[]` array, identifying it by that `id`. The agent in a session that attaches the store is shown the store's name and description.